The Anthropic organization that you sign in to matters when you connect an Amazon S3 bucket in the Claude Console for Enterprise Frontier Safeguards (beta) customer-owned storage. It must be the organization whose workspaces will use the bucket. The reason is that the IAM roles giving Anthropic access to the bucket accept only that organization's ID.